**Architecture memo: why two Claude Mythos 5.1 services stay on the 1-hour cache TTL**

*Context.* Our three services on the Claude API use Claude Mythos 5.1 with prompt caching, and each sees 10 to 30 minutes between the starts of requests that share a prefix. A proposal asked all three to adopt keep-alives: idle-time repeats of the last request with `max_tokens: 0` that refresh a 5-minute cache entry.

*The case for the proposal.* Cache reads cost 0.025x the base input price on Claude Mythos 5.1, Claude Mythos 5.2, Claude Fable 5.1 and Claude Fable 5.2. The rate is 0.05x on Claude Opus 5.6, Claude Opus 5.5, Claude Sonnet 5.6 and Claude Sonnet 5.5, and 0.1x on other models. With reads this cheap, refreshing is nearly free while a miss is costly by comparison.

*The constraint.* On the four Fable and Mythos models, `max_tokens: 0` can collide with three rejected combinations: `stream: true`, structured outputs and Message Batches. Forced `tool_choice` and `thinking.type: "enabled"` need no review, because these models already answer them with a 400.

*Decisions.*

| Service | Request trait | Outcome |
|---|---|---|
| Analyst chat | `stream: true` | Keep-alive with `stream` off, 5-minute TTL |
| Invoice field extractor | Structured outputs via `output_config.format` | 1-hour TTL |
| Bulk ticket tagger | Submitted through Message Batches | 1-hour TTL |

Only the streaming conflict can be removed by reshaping the request. The extractor and the tagger cannot be turned into valid keep-alives, so for their 5-60 minute gaps they pay the 2x write and use this marker:

```json
"cache_control": {"type": "ephemeral", "ttl": "1h"}
```